With `ANTHROPIC_ENVIRONMENT_KEY` and `ANTHROPIC_ENVIRONMENT_ID` exported, the `ant` CLI worker for self-hosted Claude Managed Agents sandboxes picks up both values when the matching flags are absent. A key given via `--environment-key` wins over the exported one. Tool calls are sandboxed to the current directory (`.`) unless `--workdir` names another. `60s` is the default for `--max-idle`, which sits alongside `--log-format` and `--unrestricted-paths` among the flags of `ant beta:worker poll`.

```sh
ant beta:worker poll --workdir /workspace
```